**Q: I keep the books for a client who uses the cash-flow-snapshot skill. Am I right that I can trace the forecast totals back to transactions right on the Summary sheet?**

Yes. In the workbook produced by the cash-flow-snapshot skill, from Anthropic's small-business plugin, the Summary sheet shows the 30/60/90-day forecast table with confidence bands. Beneath each window's row, inline sub-rows list the individual transactions that make up that window's figures, with inflows in green and outflows in red. The skill's stated purpose for this layout is to make the estimates auditable without leaving the Summary sheet, so the transactions behind the 60-day figure sit directly under the 60-day row.